Lucía, a freelance web developer, wrote a rule to warn her about a risky shell command, asked Claude Code to run that command, and saw nothing. She is about to restart everything in the hope that it helps.

For hookify, Anthropic's plugin that builds hooks from markdown rule files, a restart is not the fix: its README says rules should work immediately, with no restart needed. When a rule does not trigger, the README advises these checks:

1. Confirm that the rule file exists in the `.claude/` directory of the project root, not in the plugin directory.
2. Verify that the file's frontmatter, the YAML block at the top, has `enabled: true`.
3. Test the regex pattern separately from the rule.
4. Run `/hookify:list` to see whether the rule is loaded.

In Lucía's case, the file had been saved inside the plugin's folder, so she moved it to her project's `.claude/` directory.